`check_jti`, `jwks` and `max_jwt_lifetime_seconds` are optional arguments of `anthropic_federation_issuer`, the Anthropic Terraform provider resource for an external OIDC identity provider, and they share one behavior: removing any of them from the configuration keeps the current value. They control JTI replay protection, how signing keys are obtained, and the maximum `iat` to `exp` spread. If the last line of the block below is deleted after an apply, the issuer's limit stays at 7200.

```terraform
resource "anthropic_federation_issuer" "example_federation_issuer" {
  issuer_url               = "https://token.actions.githubusercontent.com"
  name                     = "github-actions"
  max_jwt_lifetime_seconds = 7200
}
```